Before a weekly operations meeting, a regional support manager has a list of questions. What are customers complaining about most? Are there real conversations that show it? Is phone doing worse than text? How are the agents performing?

According to its Claude marketplace listing, InfiniteWatch MCP covers each of these from within Claude. The listing says users can uncover top issues, find supporting examples, analyze trends, compare channels, identify operational risks, evaluate agent performance, access relevant how-to guidance and summarize customer interactions.

Her first question maps to top issues, her second to supporting examples, her third to comparing channels, and her last to agent performance. The connector draws on voice calls, text conversations and web sessions, and she would put each question to it in natural language.